**Side by side: the `bash_20241022` and `web_fetch_20250910` tool definitions**

The beta Messages API (`POST /v1/messages`) describes each of these tools with a definition object that has a dated `type` and a fixed `name`. `BetaToolBash20241022` uses `type: "bash_20241022"` with `name: "bash"`. `BetaWebFetchTool20250910` uses `type: "web_fetch_20250910"` with `name: "web_fetch"`. Every other field on both objects is optional.

| Optional field | `bash_20241022` | `web_fetch_20250910` |
|---|---|---|
| `allowed_callers` | yes | yes |
| `cache_control` | yes | yes |
| `defer_loading` | yes | yes |
| `strict` | yes | yes |
| `input_examples` | yes | no |
| `allowed_domains`, `blocked_domains` | no | yes |
| `citations` | no | yes |
| `max_content_tokens`, `max_uses` | no | yes |
| `url_sources` | no | yes |

Four fields are common to the two definitions. `input_examples` belongs to the bash definition alone, while the web fetch definition has six fields that bash lacks. On web fetch, `allowed_domains` and `blocked_domains` are arrays of strings or null, `max_content_tokens` and `max_uses` are numbers or null, and `citations` is an object with an optional `enabled` boolean.

The shared `allowed_callers` field is an array with the same four permitted values on both tools: `"direct"`, `"code_execution_20250825"`, `"code_execution_20260120"` and `"code_execution_20260521"`. A single string is not the right shape, even when only one value is listed.

```json
[
  {"type": "bash_20241022", "name": "bash", "allowed_callers": ["direct"], "strict": true},
  {
    "type": "web_fetch_20250910",
    "name": "web_fetch",
    "allowed_callers": ["direct", "code_execution_20260120"],
    "max_uses": 3
  }
]
```